**Q: My chat history failed to save in Claude for M365. Does the add-in report anything about my storage when that happens?**

It can. If an operation on saved chat history fails, whether a read, a save, or a delete, Claude for M365 sends a usage event for that failure. Provided the browser reports its storage estimate, the event includes two byte counts. One is the amount the add-in has stored in the browser, and the other is the most the browser allows it to store.

Both figures are the browser's estimates, and they are sent unrounded. The same event also names the browser's family, such as Edge. Usage events go to Anthropic's server at `pivot.claude.ai`.